**Do I need to create a Claude account before using Claude Desktop at my agency?**

*My agency just rolled out Claude Desktop with Claude for Government. I was about to register for a Claude account so I'd be ready. Should I use my work email for that?*

Skip the registration. When Claude Desktop is connected to Claude for Government, no separate Claude account is needed. Your agency handles setting up the app, and you sign in with the work account you already have. Open Claude, select **Sign in with your organization**, and finish in the browser that opens, where you enter your work email and sign in the way you always do at your agency.